**Keeping a predefined workflow agent up to date**

Leaving the version out does not make a predefined agent track new releases in Anthropic's Terraform provider. The entry remains on whichever version was latest at the time of adding, and it jumps to the latest only if its `id` or its list position changes. Deleting a version that was set earlier holds the current one. To follow new versions, assign the referenced agent's `version` to the `version` attribute of `multiagent.multiagent_20261001.workflows.enabled.predefined_agents.agent` in `anthropic_beta_agent`.

```terraform
# Omitted: stays at the version that was latest when added
{ agent = { id = anthropic_beta_agent.example_beta_agent.id } }

# Follows new versions
{
  agent = {
    id      = anthropic_beta_agent.example_beta_agent.id
    version = anthropic_beta_agent.example_beta_agent.version
  }
}
```